**As subscription owner, I assume I can run the whole Azure setup for Anthropic's account linking alone. Correct?**

Subscription ownership covers the second half. The setup that Anthropic's Verification Portal shows for granting verification access to an Azure subscription has two commands, and they call for different roles. The first goes to someone with a Microsoft Entra role such as Cloud Application Administrator. The second is the one that a subscription owner runs.

So unless you also hold a suitable Entra role, find the person who does and give them the first command. Whenever the cloud admin is someone other than you, send the directory (tenant) ID together with the commands. Both should be run exactly as the portal shows them.